`data-consolidate`, a skill in Anthropic's Claude for Manufacturing plugin, reads operation actuals, which are the setup and run hours per closed production work order and operation. They come from NetSuite closed work orders where licensed, or from Infor M3 work order operations. Failing those, an export or an Excel sheet supplies them. The skill notes that routings and actuals are often a spreadsheet someone keeps, and it treats that spreadsheet as a complete input.